**A one-line override in a pull request**

During code review at a car rental company, a teammate proposes a shortcut for the Claude Enterprise MCP tunnel: tell Helm to carry forward whatever settings the release already has. The same pull request removes the route to an old fleet-pricing MCP server from `values.yaml`.

The reviewer should reject the shortcut. Carrying settings forward means `--reuse-values`, and with that flag Helm can keep a route that you deleted, so the pricing route could survive the upgrade. Give Helm the complete file through `-f values.yaml`:

```bash
helm upgrade mcp-tunnel \
  oci://us-docker.pkg.dev/anthropic-public-registry/charts/tunnel:<chart-version>@<chart-digest> \
  -n mcp-tunnel \
  -f values.yaml
```

Use the chart version and digest that you recorded. An install with a different install name uses that name in place of `mcp-tunnel`.